When a Claude model or beta header ships after the Anthropic Java SDK version in your build, there is no constant for it yet. You can still use the value, because `com.anthropic.models.messages.Model` and `com.anthropic.models.beta.AnthropicBeta` are open, enum-like classes rather than closed Java `enum` types. Pass the new value as a string to the class's `of(String)` factory method, which takes any string (placeholder values shown):

```java
AnthropicBeta beta = AnthropicBeta.of("some-new-beta-2026-01-01");
Model model = Model.of("some-new-model");
```